Anthropic Sandbox Runtime (srt), a tool that enforces filesystem and network restrictions on processes at the OS level, treats reading and writing with two separate patterns. Read restrictions follow a deny-then-allow pattern: every read is allowed by default, and the configuration names what to block. Write restrictions follow an allow-only pattern: every write is denied by default, and the configuration names what to open. The settings for both sit under the `filesystem` key.